**What an older MCP server did with task metadata under the 2025 proposal**

If a client attached task metadata to a request and the Model Context Protocol (MCP) server knew nothing about tasks, the server was expected to process the request as usual. No capability had to be declared beforehand and no protocol version had to be negotiated, and an existing request worked the same with the metadata or without it. On those grounds SEP-1686 (Tasks, created 2025-10-20) claimed to break no existing MCP functionality. The claim belongs to that historical proposal, and implementers take binding rules from the current specification.